**Can I assume my MCP elicitation URL arrives unchanged?**

*My server generates the link itself, so I was going to treat what comes back in it as trustworthy when working out who the user is. Any problem?*

Yes, there is one. The Model Context Protocol (MCP) specification, version 2026-07-28, says that in all implementations of URL mode elicitation the server **MUST** ensure its mechanism for determining the user's identity is resilient to attacks where an attacker can modify the elicitation URL.

URL mode elicitation sends a user to an external URL for a sensitive interaction, and an attacker may both alter that link and send it to a victim. Your identity check has to hold up in that case. The requirement covers web-accessible servers that use session cookies as well as servers that identify the user some other way.